**Publishing into a plugin**

Publishing is one way a new version reaches an organization-owned Claude Enterprise plugin, and either a member or an administrator can do it. With content scanning on and the plugin unpinned, a publish that goes through has two effects. The published version becomes the served version, the one members receive. The plugin also becomes pinned to it, so the Plugins API reports:

```json
"served_version_pinned": true
```

A pinned plugin cannot be unpinned later.